Users of Dmitri's Model Context Protocol (MCP) server can now reach a fitness service's approval screen and click "Allow", but he hasn't written the part that runs afterward.

Dmitri is implementing third-party authorization through URL mode elicitation, the MCP feature in which a server asks the user to open a web address. The non-normative example in MCP version 2026-07-28 shows the remaining steps. After the user consents to scoped access for the MCP server, the fitness service's authorization server redirects the browser to the MCP server's `redirect_uri`, the return address of the OAuth flow.

When that page loads, the MCP server confirms that the `redirect_uri` belongs to it. It then exchanges the authorization code with the third-party authorization server for OAuth tokens and binds those tokens to the MCP user identity. The server stores and manages the tokens itself and never passes them to the MCP client.